# Access request: key for a daily Security posture comparison

**Requested by:** SIEM (security information and event management) integration team

**Item:** a Compliance Access Key for the Claude Compliance API that covers the organizations being compared.

**Scopes.** Either option works:

- Option A: `read:compliance_org_data` to read the Security posture endpoint, plus `read:compliance_activities` to read the Activity Feed.
- Option B: `read:org_audit`, which grants both reads.

**Why both sources are read.** Neither is complete. The endpoint has no history, so it shows only the present. The feed may deliver an activity late and leaves some changes unrecorded. An attestation can be older than the first activity the feed has for that security control, and rarely a change produces no activity at all. Each side can thus reveal a change absent from the other.

**Planned use.**

1. The job waits for the daily re-read of the feed to finish, which ensures late activities are in our store.
2. It calls List organizations and collects the `uuid` of every linked organization.
3. It calls the endpoint once for each.
4. For every organization that returns a 200, it keeps the `evaluated_at` of the first 200. That timestamp defines our first run for the organization.

**How the records are joined.**

| Response field | Activity field |
| --- | --- |
| `organization_id` | `organization_uuid` |
| `controls[].id` | `control` |

The activity also has its own `organization_id`, which starts with `org_` and is not the join key. One control identifier is remapped before joining: a stored activity naming `mdm_cowork_required_organization` is counted as one for `mdm_chat_required_organization`.